**Claude Code Security**

Claude Code Security is a hosted, managed product for finding vulnerabilities in code. The Claude Cookbook tutorial "The vulnerability detection agent", published April 22, 2026, described it as running the same find-and-triage capability as the do-it-yourself pipeline that the tutorial builds in Python with the Claude Agent SDK. In that pipeline, the find step reads source code looking for memory-safety bugs, and the triage step is a separate pass that re-verifies and re-scores each finding. Claude Code Security offers that capability as a product rather than as code that you assemble.